**What the Admin API covered in the `ant` CLI and SDKs at launch**

The Admin API reached the `ant` CLI and the Python, TypeScript, C#, Go, Java, PHP, and Ruby SDKs on August 26, 2026, under `client.beta.organization`. Coverage included organization info, members, invites, workspaces and workspace members, API keys, rate limits, service accounts, workload identity federation issuers and rules, and customer-managed encryption keys. Left out were usage and cost reports and the Claude Enterprise user-management and analytics endpoints, which stayed curl-only.